**Missing plugin names on Claude Code install events**

An install from a third-party marketplace can reach an OpenTelemetry backend with no plugin name, no version and no marketplace name. Claude Code omits those details for third-party marketplaces by default. Setting `OTEL_LOG_TOOL_DETAILS=1` makes it send them, as `plugin.name`, `plugin.version` and `marketplace.name` on the `claude_code.plugin_installed` event. Even with the variable set, the version shows up only if the plugin's marketplace entry declares one.